`/commercial-legal:matter-workspace none` is the subcommand of the matter-workspace skill that detaches the user from any active matter in the commercial-legal plugin (GitHub repository anthropics/claude-for-legal). A matter is one client's or engagement's workspace. The subcommand changes `Active matter:` in the practice-level CLAUDE.md, the file holding the practice profile, to `none — practice-level context only`, and it confirms with the user.